**`effort`: string form and object form**

`effort`, a key inside the `model` object of an agent in Claude Managed Agents, takes its value in either of two shapes. The short shape is a level string, one of `low`, `medium`, `high`, `xhigh` or `max`. The longer shape is an object that holds the level under `type`, such as `{"type": "high"}`. Both `model` values below are accepted and ask for `high` effort on `claude-opus-5-6`:

```json
{"id": "claude-opus-5-6", "effort": "high"}
```

```json
{"id": "claude-opus-5-6", "effort": {"type": "high"}}
```